**Q: Surely a pass is a pass? In the eval for our Claude-based SQL assistant, seven cases failed the first time and succeeded when the runner tried again, and I was going to count them as wins while hill-climbing.**

Count those seven as fails by default. For hill-climbing a Claude-powered app (iterating on changes against a fixed eval), scoring should be strict per attempt, so a case that passed only on retry is a fail unless you deliberately decide otherwise. You may make that exception, but it should be an explicit choice. Also find out which attempt your runner records. With retries there are several candidate grades, transcripts and usage figures for one case, and you need to know which of them land in the results.